Two things bother Femi about the web assistant he is prototyping with the Claude Agent SDK. Its questions arise in his server code while the person who must answer them sits in a browser, and he would like it to check what the person wants before it starts doing work.

Both concerns appear in the AskUserQuestion Previews demo, a branding assistant in Anthropic's claude-agent-sdk-demos repository. The demo round-trips questions from the SDK's `canUseTool` callback to a browser over WebSocket, so a question travels out to the page and the answer travels back. It also demonstrates plan mode steering Claude toward clarifying questions before acting.

Femi clones the repository, opens this demo's directory and follows its README to set it up. He treats it as a pattern to study, because the demos are meant for local development only and should not be deployed to production or used at scale.